# Decision guide: `"error"` or `"drop_block"` for stale thinking blocks

Claude Sonnet 5.5 ties each thinking block to the conversation prefix that produced it, meaning the system prompt, the tools array and every earlier message. A block replayed after any of those changed is stale. The Claude API setting `thinking.block_binding.prefix_mismatch_behavior` decides what happens next.

| Value | Outcome of a request with an edited earlier turn |
|---|---|
| `"error"` | Rejected with a 400, even though the thinking block is unchanged |
| `"drop_block"` | Accepted; the stale block is removed and the removal is reported |

**Choose `"error"`** when an edit to history should stop the request. The check is strict: appending " Thanks!" to the original question is enough to trigger it. In the Python SDK the failure arrives as `anthropic.BadRequestError`, the same exception raised for a bad signature.

**Choose `"drop_block"`** when the request should go through despite an edited turn. The cost is that Claude Sonnet 5.5 carries on without the reasoning in the dropped block. The response's `input_transformations` field records the loss with an entry such as `{'type': 'thinking_dropped', 'path': 'messages.1.content.0', 'reason': 'prefix_binding_mismatch'}`.

**Account defaults.** A mismatch returns a 400 by default on accounts created on or after August 31, 2026. Older accounts opt in with the `thinking-binding-controls-2026-08-01` beta header, and sending that header with an explicit value makes the behavior the same on any account.

In Python, with `tools` as your tool definitions and `messages` as the history, the value is set through `client.beta.messages.create`:

```python
import anthropic

client = anthropic.Anthropic()
response = client.beta.messages.create(
    model="claude-sonnet-5-5",
    max_tokens=16000,
    thinking={
        "type": "adaptive",
        "display": "summarized",
        "block_binding": {"prefix_mismatch_behavior": "drop_block"},  # or "error"
    },
    output_config={"effort": "xhigh"},
    tools=tools,
    betas=["thinking-binding-controls-2026-08-01"],
    messages=messages,
)
print(response.to_dict().get("input_transformations"))
```